A Claude skill that feels slow, or responses that have dropped in quality, can come from too much material being loaded. Anthropic's guide to building skills points to oversized skill content, too many skills enabled at the same time, and loading everything rather than relying on progressive disclosure, where detailed docs are linked and not placed inline. It files this symptom and these three causes under the heading "Large context issues."